A community theater's production manager is happy for an agent to draft rehearsal schedules alone. What she insists on is seeing each message before it reaches the cast's Slack workspace, and her developer was about to build a holding queue for that.

Claude Managed Agents covers this with permission policies. The `always_ask` policy is meant for any tool whose calls a person has to review first. Slack is reached through an MCP server, whose tools come in through `mcp_toolset`, and `always_ask` is already the default there. The recommended course is to leave `mcp_toolset` at that default, so the developer changes nothing for Slack.

For the prebuilt `agent_toolset_20260401`, the developer can set `default_config` to `permission_policy: {type: auto}` and still put `always_ask` on an individual tool, such as `bash`, if the manager wants to review those calls too.